Claude's capabilities, as Anthropic lists them on its claude.com homepage, cover several kinds of work. It can process large amounts of information, brainstorm ideas, and generate text and code. Anthropic also says Claude can help users understand subjects, coach them through difficult situations, and simplify busywork so they can focus on what matters most. The list ends with "and so much more," so Anthropic does not present it as complete.